After submitting asynchronous Messages API requests as a Message Batch, Java code usually keeps the returned batch object in a variable. Its type depends on the route taken in the Claude Java SDK. On `client.messages().batches()` it is `MessageBatch`. A batch that needs a beta feature travels through `client.beta().messages().batches()` instead, where result classes gain a `Beta` prefix, and there the batch object's class is `BetaMessageBatch`.